A penetration-testing firm, verified by Anthropic, is choosing where to host a new report-writing agent. Its infrastructure lives on AWS, and the architect also hopes that adding Claude Mythos 5.2 beside two older Mythos jobs will bring fresh capacity.

Hosting needs checking first. Claude Mythos 5.2 (`claude-mythos-5-2`) is available on the Claude API and on Claude Models on Google Cloud (Anthropic managed). It is not listed for Claude Platform on AWS. Any platform beyond those first two should be confirmed on the model's docs page before the design depends on it.

Capacity will not grow. Claude Mythos 5.2 shares one combined rate limit with Claude Mythos 5.1 and Claude Mythos 5, so the new agent and the two existing jobs all draw from a single allowance. The architect should size the three workloads together against that one limit.